**What `Bash(git push *)` and `Bash(gh pr create *)` match**

`Bash(git push *)` and `Bash(gh pr create *)` are Claude Code ask rules, placed under `permissions.ask` to get a prompt before pushes and pull requests in auto mode. They match only commands that begin with `git push` or `gh pr create`. If Claude writes a push differently, as in these forms, the rule doesn't match and no checkpoint occurs:

```
git -C <dir> push
git -c <key>=<value> push
```

A PreToolUse hook can provide a checkpoint that inspects the full command text.